Someone at a greeting-video service submitted a bulk job with the wrong script template. The night-shift operator can see the job in the admin tool's list, but pressing the stop button does nothing except report a permission failure.

Message batches on Claude Platform on AWS have a separate AWS IAM action for each of these operations. Showing the list (`GET /v1/messages/batches`) takes `ListBatchInferences`, which the operator's role already holds. Stopping a batch is `POST /v1/messages/batches/{id}/cancel`, and it takes `CancelBatchInference`. Removing a batch is `DELETE /v1/messages/batches/{id}`, and it takes `DeleteBatchInference`.

Granting `aws-external-anthropic:CancelBatchInference` makes the stop button work. Because removal is authorized independently, the team can let operators cancel mistaken batches while giving `aws-external-anthropic:DeleteBatchInference` only to the cleanup job that removes batches later.